Tobias administers laptops for several hundred engineers. He dreads touching every machine to switch on usage reporting, and he worries that names typed into local settings will be wrong.

The Claude apps gateway removes both problems for Claude Code on Google Cloud. It is a self-hosted service that runs in the organization's Google Cloud project between Claude Code and Claude on Google Cloud, and developers sign in to it through the company's identity provider (IdP). Tobias sets one telemetry destination on the gateway, and the gateway turns telemetry on for signed-in developers, so no machine needs separate configuration. Every export is also tagged with the developer's verified email and IdP groups, taken from their sign-in rather than from values configured on the client side.